Wei's monorepo has separate instructions for each package folder. His interactive Claude Code session started with no complaints, but when he asked for a refactor touching several packages, notices showed up in the middle of the work, ending with this line:

```text
and 3 more instruction files not loaded
```

The timing follows from where the files live. When a subdirectory has its own memory file, meaning a file of instructions for Claude, and that file can't be loaded as Claude works with files there, Claude Code shows the `Instruction file not loaded` lines in the conversation during the turn. They take the usual form: a reason in parentheses, such as `a Read deny rule covers it`, and a `path:` line.

The final line is a count. It appears when more files are withheld than the lines name, so Wei has three withheld files beyond those listed.